An approximate place can accompany the searches of a Claude Managed Agents agent, but not its page fetches. The object needs `"type": "approximate"` plus one or more of `city`, `region`, `country` and `timezone`; `type` by itself is incomplete. Countries use two uppercase letters from ISO 3166-1, and time zones use IANA names. The Console's agent form covers the web tools' allow and block lists, whereas this object is edited in the Raw view. It is the `user_location` setting of `web_search`:

```json
{ "type": "web_search", "name": "web_search", "enabled": true, "user_location": { "type": "approximate", "timezone": "America/Los_Angeles" } }
```